**Filtered by `models[]`, got a successful response with zero rows, and I know we used that model. What gives?**

Check the spelling first. In the Usage and Cost Analytics API (beta), a misspelled `models[]` name raises no error. It simply matches nothing. Unknown API key IDs and workspace IDs behave the same way, so a typo in `api_key_ids[]` or `workspace_ids[]` looks just like an absence of usage. This is a change from the legacy Usage and Cost API, which returns an error for an unknown API key or workspace ID.

You can confirm key and workspace IDs with the List API Keys and List Workspaces endpoints or in the Claude Console. Each filter list takes up to 100 values.